Half of Noor's new search filter exists only on her laptop, spread across six modified files that don't compile yet. She wants Claude's help finishing it and is considering pushing a throwaway "work in progress" commit just so the code is on GitHub.

She can skip that commit. With uncommitted work in a local repository, the better option is to use Claude Code locally, in Claude Desktop, the terminal, or an IDE. A cloud session runs on cloud infrastructure and works from a clone of her GitHub repository, whereas a local session runs on her own machine, where her edits already are. Using Claude Code locally keeps everything in one place. Noor can open a local session in the project and iterate quickly on her changes without committing or pushing work that isn't ready yet.